**We install most of our tooling through Homebrew. Is a tap on the cards for the QuickDesign CLI, and what else is lined up for 1.0?**

A Homebrew tap is planned. The README roadmap for `@quickdesign/cli`, the command-line interface for QuickDesign, lists three items for v1.0: plugins, opt-in telemetry and a Homebrew tap. That milestone is not marked complete, so all three are plans and not shipped features; the roadmap checks off only v0.1, v0.2 and v0.3. The telemetry is described as opt-in. For now, the README says the `quickdesign` binary ships via npm, which requires Node.js ≥ 18.17:

```bash
npm install -g @quickdesign/cli
```